**I wrote a helper that looks up MCP tunnel digests in the registry and feeds them to cosign. Anything wrong with that design?**

The lookup uses the wrong place. Older MCP tunnel releases are signed too, so a digest for an old release also passes the cosign signature check, and your helper would report success on the wrong version.

For Claude Enterprise MCP tunnels, take these values from the MCP tunnel releases page: the chart version and the three digests, for the chart, the `tunnel-gateway` image and the `tunnel-client` image. Each digest starts with `sha256:`. The same page gives the new value for `--certificate-identity-regexp` if the signing identity changes. Use the version and digests from that page in verification and in every later upgrade step.